Nadia is reviewing an open-source project in plan mode with Claude Code. She presses `←` and starts a second task in a directory whose `.claude/settings.json` sets `defaultMode` to `acceptEdits`. She expects that mode, but the task starts in plan mode.

This follows from a rule in agent view, the research preview for managing background sessions, when it is opened with `←`. Claude Code refuses a `permissions.defaultMode` from the project's `.claude/settings.json` or `.claude/settings.local.json` that selects a more permissive mode than the session she came from was in. Because `acceptEdits` is more permissive than plan, the project's value is refused and the new session takes plan mode from her original session.

The location of the setting changes the outcome. If Nadia moves the same `defaultMode` to `~/.claude/settings.json`, the new session starts in `acceptEdits` mode.